Four roles can change Claude Tag Bundles in claude.ai, which matters when the Claude Tag API (beta, Claude Enterprise organizations only) can't change a Bundle's contents. Organization owners and Claude Tag admins create, edit, and delete Bundles. Channel managers and on-call members can make limited changes to some Bundles. Deleting a Bundle that a channel rule applies (a rule that applies it to channels by name) is reserved for an organization owner.